**Leaving the chat so the server shuts down**

A user of the TypeScript client built in the Model Context Protocol (MCP) "Build an MCP client" tutorial has two exit keys with different effects. To have the MCP server shut down before the client quits, press Ctrl-D: the input closes and the interactive loop finishes. Ctrl-C halts the client immediately, because its readline interface `rl` has this handler:

```typescript
rl.on("SIGINT", () => process.exit(130));
```

On the Ctrl-D path, the connection is released by `await this.mcp.close()`, which is the single statement inside the client's `cleanup()` method.